# Code review: shell aliases for Claude Code's renderers

A teammate proposed three aliases for launching the Claude Code CLI on macOS and Linux. They control fullscreen rendering, the research preview renderer that uses the alternate screen buffer, and its alternative, the classic renderer.

```bash
alias cc-full='CLAUDE_CODE_NO_FLICKER=1 claude'
alias cc-repaint='CLAUDE_CODE_NO_FLICKER=1 CLAUDE_CODE_ALT_SCREEN_FULL_REPAINT=1 claude'
alias cc-classic='CLAUDE_CODE_DISABLE_ALTERNATE_SCREEN=1 claude'
```

**`cc-full`.** This works, but note what it bypasses. Claude Code normally drops to the classic renderer after a fullscreen session crashes during startup. With `CLAUDE_CODE_NO_FLICKER=1`, the session renders fullscreen despite an earlier failed start, and it isn't added to the failed-start count. Please also write down how to turn it off: someone who enabled fullscreen through this variable disables it by unsetting `CLAUDE_CODE_NO_FLICKER`, which here means not using the alias. The other way to turn fullscreen off is `/tui default`. That command may show an optional feedback prompt (`Enter` sends a typed reason, `Esc` skips) and relaunches into the classic renderer in both cases.

**`cc-repaint`.** Approved as a remedy for stale or misplaced text. The second variable replaces incremental updates with a repaint of every cell on every frame. PowerShell users need different syntax for it:

```powershell
$env:CLAUDE_CODE_ALT_SCREEN_FULL_REPAINT = "1"
claude
```

**`cc-classic`.** Correct: the variable forces the classic renderer even when the saved `tui` setting selects fullscreen. Add a comment about the exception. It has no effect on background sessions opened from agent view or `claude attach`, which remain fullscreen.